**Launch checklist for a remote session poller**

Before shipping a job that polls the Compliance API (Claude Enterprise only) for remote sessions with new activity, confirm each item. The job calls `GET /v1/compliance/apps/sessions/remote` with `order_by=updated_at`, where `updated_at` is the time of a session's latest transcript activity.

- [ ] **The job stores when each run starts.** The next `updated_at.gte` is roughly 2 hours earlier than the start of the last completed run. The initial listing in the default order counts as a run.
- [ ] **A run is marked complete late.** That happens only after `next_page` is `null` and the transcripts are fetched.
- [ ] **No cursor is derived from response timestamps.** `updated_at` can trail activity, by 1 hour or more during a long turn, and times for different sessions can be stored out of order.
- [ ] **Parameters are identical on every page** until `next_page` comes back `null`.
- [ ] **Writes are keyed on `id`.** Overlapping runs repeat sessions, and so can a single run when a session is active during it. The latest session entry wins, and messages are deduplicated on their own `id`.
- [ ] **An unchanged `updated_at` never skips a transcript fetch.**
- [ ] **`organization_ids[]` is the only extra filter.** Any other filter with this order returns a 400, as does an `updated_at.*` filter without `order_by=updated_at`.
- [ ] **Scheduling accounts for rate limits.** Requests in this order have a limit of their own.
- [ ] **A full listing in the default order runs from time to time.** Status changes and deletions leave `updated_at` alone, so polling never reports them. Rarely, activity time is recorded late or never, and the poll misses it without an error. Transcript retrieval does not rely on that time.